Each reply that Claude sends to a podcast show-notes generator may hold draft text, a request to fetch an episode's timestamps, or both. Looping over the reply in Go, the developer needs to know which kind of piece each item is.

In the Claude Go SDK, every item in `resp.Content` has the type `ContentBlockUnion`. That type is a flattened struct rather than one specific kind of block, so call `block.AsAny()` to get the actual variant. A type assertion picks out a single kind:

```go
for _, block := range resp.Content {
    if text, ok := block.AsAny().(anthropic.TextBlock); ok {
        fmt.Println(text.Text)
    }
}
```

A type switch suits tool calls, which arrive as `anthropic.ToolUseBlock`:

```go
switch variant := block.AsAny().(type) {
case anthropic.ToolUseBlock:
    fmt.Println(variant.JSON.Input.Raw())
}
```

Both forms are used in a manual tool-use loop on the Claude Messages API.